**What does `thinking_mismatch_allowed` mean? Our Claude requests succeed, so I've been reading it as permission to keep editing history.**

It means that preserved thinking's prefix check, which tests whether the conversation before a replayed `thinking` block is unchanged, was only recorded. That can happen when `prefix_mismatch_behavior` is unset, and it isn't a promise. The field's default differs by model and by surface, and a later request can get a 400 instead.

A production harness should set the field explicitly, to `"error"` or `"drop_block"` (the latter needs `adaptive` thinking), and then monitor the entries or the 400s. Send the `thinking-binding-controls-2026-08-01` beta as well: without it the response has no `input_transformations` and drops are silent, which says nothing about whether the history is clean.